**Q: I've built coding bots that fall over when CI fails. I gather the issue-to-PR archetype in launch-your-agent includes recovery from the very first version. Is that right?**

That's right. In the examples bank of Anthropic's launch-your-agent skill, the v0 (first version) of "Engineering agent: issue → PR" takes an issue, fixes it, opens the pull request, and recovers when CI or review pushes back. It is drawn from two Claude Managed Agents cookbooks, `CMA_orchestrate_issue_to_pr` and `fix_failing_tests`.

What the bank leaves for later is a set of three next directions: GitHub MCP plus a vault for credentials, triggering the agent from the founder's tracker, and running a grounding pass on an unfamiliar repo first, following the `explore_unfamiliar_codebase` tutorial.